# What the prompts say in two Claude Code Action examples

In Claude Code Action, the GitHub action that runs Claude Code on pull requests and issues, the `prompt` input carries a workflow's instructions to Claude. Two examples in the action's solutions guide, the external contributor review and the weekly maintenance job, can each be read in three parts: context, tasks and reporting instructions.

Context comes first. The external contributor prompt passes `REPO`, `PR NUMBER` and a third line, `CONTRIBUTOR: ${{ github.event.pull_request.user.login }}`, which puts the contributor's username in front of Claude. The maintenance prompt opens with `REPO` alone.

Tasks follow. For a first-time contribution, the prompt asks for a comprehensive review with five areas of focus: compliance with project coding standards, proper test coverage (unit and integration), documentation for new features, potential breaking changes, and license header requirements. The maintenance prompt also has five entries. Claude is asked to look for outdated dependencies in package.json, use `npm audit` to scan for security vulnerabilities, review open issues older than 90 days, check recent commits for TODO comments, and verify that the examples in README.md still work.

Reporting instructions come last. The contributor prompt sets the tone and the channel: "Be welcoming but thorough in your review. Use inline comments for code-specific feedback." The guide expects a detailed review that helps new contributors understand project standards, though it warns that this workflow as written doesn't run Claude on pull requests from forks. The maintenance prompt directs any findings into a single summary issue, and adds comments on open PRs if critical security issues are found.